Diego builds websites for local restaurants as a freelancer. He has two separate wishes for Claude Code: a connection to outside tools, and ready-made know-how for planning and design. He isn't sure whether these are the same kind of add-on.

The Claude Code Setup plugin, which scans a codebase and recommends automations, treats them as two categories. MCP Servers is the category for external integrations, and its examples are context7 for docs and Playwright for frontend. Skills is the category for packaged expertise, and its examples are the Plan agent and frontend-design.

Diego's first wish falls under MCP Servers and his second under Skills. Claude uses the plugin's skill to recommend the top 1-2 automations in each category, so asking "recommend automations for this project" covers both at once. The names above are examples of each category, and the recommendations themselves are tailored to the codebase.